Reverting a subagent from a tool back to its original handoff is recommended only after an attempted fix has failed. A worse eval score first prompts a reading of the traces and a recommended fix; with the person's agreement, that fix is applied and scored as a new variant. Should the rerun remain worse, the recommendation becomes a return to the handoff, with a note in `PLAN.md` recording what the tool version lost on. This sequence covers the "Worse" and "Still worse after a fix" outcomes in step 4 of the skill in Anthropic's single-agent-loop-kit.